**`--claudeai` on `claude plugin marketplace add`**

The `--claudeai` flag makes `claude plugin marketplace add` read its argument as the name of a marketplace hosted on claude.ai. It requires Claude Code v2.1.273 or later. Use the name printed under `From claude.ai:` in the output of `claude plugin marketplace list`.

```bash
claude plugin marketplace add --claudeai claudeai-organization-library
```

The command refuses `--scope` and `--sparse` alongside this flag. Such a marketplace is hosted for your account and isn't declared in a settings file, so a project's `.claude/settings.json` can't share it.